**The Claims tab in Okta and Anthropic federation rules**

The **Claims** tab of an Okta custom authorization server adds custom claims to the access tokens it issues. In Workload Identity Federation to the Claude API, those claims give an Anthropic federation rule something to match besides the service app's Client ID, which allows finer-grained scoping. The rule can test them in two ways: through its `claims` map, or through a `condition` written in Common Expression Language (CEL). Adding custom claims is optional.